**Q: I'm adding several new tools of my own to an agent in Claude Managed Agents. Some only read data, and one deletes records for good. Which permission setting should each get?**

For a new custom tool, the recommended `permission_policy` is `auto`, provided that your client checks `evaluated_permission` on each `agent.custom_tool_use` event and runs only allowed or approved calls. That suits your read-only tools.

Choose `always_ask` in three situations: a person must approve the call, you can't undo the tool's effects, or relayed end-user text alone should not make the tool run. Permanent deletion falls under the second case, so give that tool `"permission_policy": { "type": "always_ask" }`.

This advice covers new tools. Leave an existing tool's policy as it is unless the person you are building for asks to change it.